Where do the trust policies and permissions come from when custom-built IAM roles have to be rebuilt? The question arises in the Enterprise Frontier Safeguards (EFS) beta for a customer-owned Amazon S3 bucket whose roles were made with in-house tooling. The rebuilt roles reuse the original names, and anyone who discarded the reference should reach out to the Anthropic account team. That reference is the file from the **Connect storage** dialog.